**The `anthropic-version` header on a Rust Bedrock client**

`anthropic-version` is the header that names the API version of a request. With the Anthropic Rust SDK on Amazon Bedrock's `bedrock-runtime` endpoint, Claude models numbered 4.6 or lower need it set to `bedrock-2023-05-31`, and the place to set it is the client builder. The rule covers both forms of a model ID, so `global.anthropic.claude-opus-4-6-v1` and `us.anthropic.claude-opus-4-6-v1` need the same line.

```rust
use anthropic::platforms::bedrock;

let client = bedrock::ClientBuilder::from_env()
    .region("us-west-2")
    .default_header("anthropic-version", "bedrock-2023-05-31")
    .build()?;
```